**Fields whose `mapping` starts with `https://`**

In the results of the TRES `exchangeRequiredFields` query, which lists the credential fields for an exchange, a field whose `mapping` value starts with `https://` is an integration guide link rather than a credential input. The tres-wallets-upload skill, part of the TRES Finance plugin for Claude Code, therefore tells Claude to skip such a field when asking for values and to display it as a clickable link. The remaining fields are stored as the credentials to collect.